A game studio's nightly job searches its engine code for defects with Claude Fable 5.1. The build engineer has put off moving to the newer version, assuming that better results will mean a larger invoice.

Anthropic's internal defect-search benchmark points the other way. With each model running alone, Claude Fable 5.2 scored higher than Claude Fable 5.1 at every effort level and cost less:

| Effort | Score gain for Fable 5.2 | Cost |
| --- | --- | --- |
| `low` | 3.6 points | 32% less |
| `medium` | 3.8 points | 37% less |
| `high` | 6.1 points | 21% less |

These figures come from one benchmark at the list prices of the time. The engineer should run a sample of real nightly tasks on both models at matching effort, record cost per task beside the score, and switch if the studio's results agree.